For a paginated view of tasks, the Model Context Protocol (MCP) proposal SEP-1686 (created 2025-10-20) shows a response with a `tasks` array plus `nextCursor`. Each example entry has `taskId`, `status` and `keepAlive`; only the `working` task carries `pollFrequency`:

```json
{
  "jsonrpc": "2.0",
  "id": 5,
  "result": {
    "tasks": [
      {
        "taskId": "786512e2-9e0d-44bd-8f29-789f320fe840",
        "status": "working",
        "keepAlive": 30000,
        "pollFrequency": 5000
      },
      {
        "taskId": "abc123-def456-ghi789",
        "status": "completed",
        "keepAlive": 60000
      }
    ],
    "nextCursor": "next-page-cursor"
  }
}
```

The request that produces it accepts an optional `cursor` in `params` and is named `tasks/list`. This format comes from the experimental design shipped in the `2025-11-25` specification, with later changes not reflected.